Two things can be true at once for an organization's own bucket in the Enterprise Frontier Safeguards beta: its IAM roles for Transcripts and Safety Cases are failing, and Anthropic's most recent test of the bucket passed. An administrator investigating those roles therefore can't rule out a fault just because no failure was reported. The test with this gap is the daily check, which Anthropic runs once a day on customer-owned storage.